**Troubleshooting: an error from Claude got past your review**

*Symptom.* You relied on work that Claude produced and discovered a mistake only afterward.

*What others reported.* Anthropic's Education Report "How people check Claude's work" interviewed 129 Claude Academy participants, most of them daily users, and recorded 18 meaningful accounts of missing an error Claude had made. Half of the people with such a story said it changed how they work today. This is one of the report's three main patterns: errors caught too late can prompt creative new habits of discernment, the report's term concerning the accuracy and relevance of AI's outputs. The other two patterns are that checking usually means validating against external sources and that missing domain expertise is the biggest barrier.

*A cause to consider.* Sixty-two participants named a barrier to discernment, and lack of subject matter expertise topped their list. Anthropic had expected time pressure to come first. An answer is difficult to judge when you are unsure what good looks like. Some non-technical participants, led by Claude through software-development solutions, could not tell good code or architecture decisions from bad ones.

*Fixes that participants adopted.*

1. Require Claude to quote its source text before it offers a recommendation or analysis.
2. Put an approval gate at each step of a multi-step task, so that review does not wait until the end.
3. Run multiple AI agents at once, with one producing the work and others checking different parts of it.

These participants did not check harder or become experts in a new field overnight. They restructured their workflows and refined the set of practices they use to validate Claude's work.